Enterprise Frontier Safeguards is a beta offering from Anthropic, and the Safety Cases API, which lists, reads, and responds to Safety Cases over HTTP, falls under it. A customer's use of Enterprise Frontier Safeguards is governed by that customer's agreement with Anthropic. Examples of such terms are the Internal use only terms, the Commercial Terms of Service at `https://www.anthropic.com/legal/commercial-terms`, and the Service Specific Terms at `https://www.anthropic.com/legal/service-specific-terms`.